**I assume Claude gets some exported copy of our Wealthbox records, so nothing I ask it to change would touch the real CRM. Correct?**

That's mistaken. According to the Wealthbox connector's listing in the Claude marketplace, Claude "works directly against your live CRM data." The CRM here is Wealthbox itself, the system where an advisory firm keeps its client relationships. The listing gives three examples of what a user can ask Claude to do: prep for a client meeting, follow up on a deal, or update a record. Each of those requests runs against the firm's live data, so asking Claude to update a record acts on the real record in Wealthbox, and meeting prep draws on what is currently stored there.